The "Custom" member role on a Claude Enterprise plan is what makes custom roles apply to a person. Custom roles, the permission sets that an organization defines for feature access, affect only members who have this setting. Members with the User, Admin, or Owner role take their permissions directly from that role, and custom roles play no part in what they can do.